Comparison is part of the finish line for every structural change in Anthropic's single-agent-loop skill (anthropics/single-agent-loop-kit): merging one pair, folding one subagent, or calling one kept subagent as a tool only completes its step once the result has been compared. The two earlier steps end on the person's judgment, since the audit needs them to have seen the inventory and agreed the verdicts, and the baseline needs a score for the current system that they trust. Tidy prompt, skills and ownership rules mark the end of the final upkeep step.